The IP allowlist (beta) blocks people as well as API calls. Someone who connects to a Claude organization from an address outside the list sees a page titled "Your current network can't access this organization". Organization admins get no automatic exemption, and neither do owners in Claude Enterprise. The organization can optionally give them a way back in to avoid lockout, and in that case they can reach only the allowlist settings.